MCP tools are the right fit, Anthropic says, when an agent needs to take an action, read live data from a system, or return a result in a fixed shape. Anthropic's article "Building agents: When to fold subagents into your main agent loop" recommends grouping tools by user intent, not one tool per API, because tool choice tends to degrade once the system prompt exceeds 30-50 tool definitions. It also recommends tool search with deferred loading, so the agent sees short descriptions and loads a tool fully only when needed.